**I just streamed my first Claude response with cURL, and the first two events have no actual words in them. What are they for?**

Those two Server-Sent Events set up the message and its first block. In a Claude Messages API stream, `message_start` carries a `message` object that includes the message `id`, which begins with `msg_`. Next, `content_block_start` opens a block of content, giving it an `index` and describing it in `content_block`:

```
event: message_start
data: {"type":"message_start","message":{"id":"msg_...","type":"message",...}}

event: content_block_start
data: {"type":"content_block_start","index":0,"content_block":{"type":"text","text":""}}
```

Here the block at index 0 has type `text` and starts with an empty string. The words follow in `content_block_delta` events.